Different screens of a recipe app need different behavior from one set of functions. Free chat may or may not touch the pantry lookup, the shopping-list button should always trigger an action, and the closing summary must trigger none. The Claude Messages API controls this per request with `tool_choice`, which has four types:

- `auto`, the default, leaves the decision to Claude.
- `any` forces a call to one of the provided tools.
- `tool` forces a call to the tool that the request names.
- `none` prevents tool calls.

The summary screen sends:

```json
{
  "tool_choice": { "type": "none" }
}
```

The two forcing types have limits. Claude Haiku 5.5 accepts `any` and `tool`, whereas Claude Fable 5.2 and 5.1, Claude Mythos 5.2 and 5.1, Claude Opus 5.6 and 5.5, and Claude Sonnet 5.6 and 5.5 return a 400 error. Forcing is also unavailable on every model with manual extended thinking (`thinking: {"type": "enabled"}`).